**SEP-2207 rejected always issuing refresh tokens**

SEP-2207 (OIDC-Flavored Refresh Token Guidance), created 2026-02-04 for the Model Context Protocol (MCP), weighed a simple alternative: have Authorization Servers always issue refresh tokens. It rejected that approach because it ignores client capabilities and Authorization Server security policies. In the accepted design the Authorization Server keeps its discretion, and an MCP client MUST NOT assume that advertising support or requesting the `offline_access` scope guarantees it a refresh token.